Accepting the **Platform Zero Data Retention terms** works as an organization-wide switch on Claude Platform. It turns on zero data retention (ZDR) access to the models those terms cover in each workspace that lacks 30-day retention, and the Default Workspace counts as one. A vendor whose customers ("end customers") apply to Anthropic for ZDR should therefore finish splitting traffic into separate workspaces before its admin accepts. Otherwise, end customers whom Anthropic has not approved would get ZDR in those workspaces. One exception exists: a vendor that uses only a model for which Anthropic set a later date need not finish separating first.